Not every answered admin request in the Claude Compliance API feed (`GET /v1/compliance/activities`) names a requester or a role. Some request types are filed by no member account, and for those the requester is left unset; otherwise the member who filed the request is given in `requester_user_id`. When the request was for a role, the role the member wanted is given in `requested_role`. Both are optional, nullable strings on the `admin_request_resolved` activity, so code that parses it should handle a missing or null value.